A generic OAuth library inside a photography-studio gallery captioner attaches the originally requested permissions to every token call. Renewing a studio's Claude credentials now fails with `invalid_scope`.

Linked billing on Claude Platform OAuth (beta) rejects a refresh request that carries a `scope` parameter, so the developer configures the library to leave `scope` out of refreshes sent to `auth.claude.com`. The same `invalid_scope` error has a second cause: `billing:attribution` is no longer on the app. If the outgoing request turns out to have no `scope` parameter, the app's settings are the next place to look. Neither cause revokes anything. The studio's stored refresh token, which the app exchanges for a new pair of tokens, can be sent again as soon as the parameter is removed or `billing:attribution` is back on the app.